The Resolume Arena MCP Server, the official Resolume MCP server, is used to build and manage compositions in Resolume Arena through natural language. It can load sources, and it can apply effects or remove them. It also changes how a composition is structured by adding and removing layers, columns and groups. These functions require Resolume Arena 7.26 or later.